# Common misreadings of Claude Code's gateway headers

The headers below, apart from the agent ID, are gateway hint headers: per-request routing facts from Claude Code v2.1.273 or later, which a custom base URL receives only with `CLAUDE_CODE_GATEWAY_HINT_HEADERS=1`.

**"No `x-claude-code-agent-type` means no subagent."** The type is present only on a subagent's own turns. Its compaction and side requests keep the agent ID and omit the type.

**"The agent type shows our agent's name."** User-chosen names are never sent. A user-defined agent appears as `custom`. Built-in types use names such as `Explore`, `Plan`, or `general-purpose`, an agent team member in the lead's process is `teammate`, and a fork is `fork`.

**"An agent ID always stays the same."** Subagent IDs are regenerated at each spawn. Teammate agents, an agent team's named members, are the ones that reuse a stable name-based ID across reconnections.

**"No `x-claude-code-prev-tool-durations` means no tools ran."** That header of tool run times is never on compaction calls, side requests, or a new prompt's first request. Its entries also don't total the time between requests, since permission prompts and hooks are excluded and parallel calls report separately.

**"Every summary request has `x-claude-code-compaction`."** Only the request summarizing the conversation during a compaction has it, not a background summary written beforehand. Its value is `manual` for `/compact`, `reactive` after the API rejects a too-long request, and `auto` near the auto-compact window or for idle compaction in an interactive terminal session.

**"`x-claude-code-context-compacted` persists after compaction."** It appears once, with those same values, on the first main-conversation request afterwards. The old prefix is then unused, and a cache keyed on it can be dropped.